An empty string in Go, `Optional.empty()` in Java, `nil` in Ruby, `None` in Python and `null` in raw JSON all mean the same thing in a paused Claude Messages API response: no summary was written. Nothing exists to stand in for the earlier conversation, so the client should hold on to its original messages when it continues. The value sits in the `compaction` block's `content` field (`Content` for C# and Go), returned because `pause_after_compaction`, an option of the threshold compaction beta (`compact_20260112`), pauses even without a summary.